**Scheduled Claude Code jobs that need local files but no open session**

Some recurring jobs must read files on your computer yet shouldn't depend on a Claude Code session staying open. The fitting option executes locally, survives restarts, and only requires that the machine is powered on. You can set its permission prompts task by task, and it draws MCP servers from both config files and connectors. Through the forms, the shortest interval is 1 hour; if Claude sets the schedule, it can be as short as 1 minute. That option is a Desktop scheduled task.